A skeptical graduate program director asks how anyone could tell whether weeks of structured planning helped a student. Skill 9, the Meta-Framework of the scientific-problem-selection skill in Anthropic's bio-research plugin, lists success indicators at three horizons.

Immediately: a clearer project vision, an honest assessment of risks, contingency plans for failures, compelling communication materials, alignment between project and values, and confidence in the problem choice.

At 6 months: major decisions made faster, adversity handled productively, no existential crises, regular Level 2 evaluation (the strategic review scheduled in Skill 5, as distinct from execution), and a project on track or pivoting smartly.

At 2 years: published results or strong progress, dead-end projects avoided, multiple high-quality options at decision points, skills developed as planned, and a career trajectory aligned with goals. The framework calls time well-spent "the ultimate measure."